The ad-manager skill, part of Anthropic's Small Business plugin in the GitHub repository anthropics/knowledge-work-plugins, counts it as an error to pause a campaign because cost per lead jumped for one week. Its gotchas file, a list of failure modes that waste an owner's ad budget, illustrates the error with this bad response:

```
Cost per lead jumped from USD 54 to USD 89 this week. Pause the campaign.
```

The dollar figures are sample numbers for an example account. The case sits under the gotcha titled "reading two weeks as a trend."